Moving a Claude Managed Agents (beta) webhook receiver to another URL can't be done with a redirect. Register a new endpoint at the new address with identical event types, delete the old endpoint, and point the `ANTHROPIC_WEBHOOK_SIGNING_KEY` environment variable at the new endpoint's separate secret. Serving a `3xx` instead disables the endpoint on the very first try, unretried, and sets `disabled_reason` to `auto-disabled: endpoint URL returned a redirect (3xx)`.